**No hand-written cleanup script needed after a failed upgrade**

An engineer at a solar-panel installer upgrades the self-run agents that draft customer quotes, and the upgrade fails. Worried that the database step can only run once, the engineer begins sketching SQL to undo whatever it changed.

That script isn't part of the recovery for self-hosted Claude Managed Agents. The migration, which is the database schema change that runs before the servers start, is safe to repeat. Recovery from a failed upgrade has three parts:

1. Read the logs: the migration log and the server log.
2. Fix the cause that they reveal.
3. Start the new release again.

One Kubernetes case needs a check first. If `helm upgrade` hung or timed out, look at the migration's Job before retrying, since it keeps running after Helm gives up and another attempt restarts any unfinished index build.